A developer leaving Claude Fable 5 for its newer release doesn't need to plan for a different tokenizer, a different context window or different output limits. Those match, and so do the API surface and the always-on adaptive thinking, in which the model determines its own amount of thinking. Requests must name the new model, though. Replace `claude-fable-5` with `claude-fable-5-2`, the ID of Claude Fable 5.2.